**`mcp_authentication_failed_error` and `mcp_connection_failed_error`**

These two error types can appear in a `session.error` event when a Claude Managed Agents session with a `wag` credential (workload authorization grant, beta) fails to authenticate while connecting to an MCP server. `mcp_authentication_failed_error` signals that the grant or the token was refused. `mcp_connection_failed_error` signals that the token endpoint is unavailable. In either case the turn keeps going, but the agent lacks that server's tools for it.